**I opened Claude Code in VS Code and there's just a chat, no login page. How do I get to my work gateway's sign-in?**

When the chat panel of the Claude Code VS Code extension shows a conversation in place of the sign-in screen, go to the prompt box at the bottom of the panel and type `/`. Select **Sign in to Cloud gateway** from the entries that appear. If that entry isn't in the list, select **Switch account**, which opens the sign-in screen.

From that screen, click **Cloud gateway** to begin signing in to your organization's Claude apps gateway. Gateway sign-in from the panel requires Claude Code v2.1.316 or later, and the gateway URL must already be set on your computer.